**I walk away from my desk a lot and Claude Code sits waiting on a tool approval. Could those prompts reach my phone somehow?**

They can, through permission relay for `--channels`. The `--channels` flag arrived as a research preview in Claude Code 2.1.80 (March 19, 2026) to let MCP servers push messages into your session. Version 2.1.81 (March 20, 2026) added permission relay, which let channel servers forward tool approval prompts to your phone. The channel server has to declare the permission capability for this to work.

One restriction followed: Claude Code 2.1.83 (March 25, 2026) disabled `AskUserQuestion` and the plan-mode tools when `--channels` is active.